Every time a colleague requests a new video script, Mei hand-edits an old prompt, swaps in the subject and adjusts the tone before sending it to the Claude API. She makes videos for a science museum and would like the process to run without her.

The routing workflow pattern covers this. Claude first classifies the topic into a genre, and the application then selects a prompt template for that genre. Each template is a full script generation prompt containing a "TOPIC" placeholder, which marks where the user's subject belongs.

An educational template, for example, might ask Claude to "develop a clear, engaging script that transforms complex information into digestible insights using relatable examples and thought-provoking questions." Mei writes that template once, writes counterparts for genres such as Comedy and Storytelling, and lets her server send the chosen template with the requested topic.